Dictation on Claude Mobile, which converts speech into written prompts in Claude for iOS and Android, may be followed by a request for feedback. After a person dictates in some languages, Anthropic may ask them how the dictation went. This applies to some languages only, and it is a possibility rather than a guaranteed step.